Post ideas can come from generic brainstorming, or they can rest on what has actually worked for a particular account. The second approach is the stated purpose of one skill in the Antwork plugin for Claude. A user who wants hooks, angles or content ideas of that account-grounded kind is served by `antwork-ideas`.